**What task push notifications could report, according to SEP-1686**

Task push notifications, sketched as future work in the Model Context Protocol (MCP) proposal SEP-1686 (created 2025-10-20), would have let a server inform clients of three kinds of event: a task completing or failing, a task reaching a milestone or significant state transition, and a task requiring input. The last case would complement the `input_required` status. Delivery could use webhook-style mechanisms or persistent notification channels, depending on the transport's capabilities. These were suggestions in a proposal now kept as history; the current MCP specification is authoritative.